To learn exactly how many sub-transactions a TRES Finance rollup rule will match, Claude can ask the engine itself instead of reconstructing each filter manually. The `subTransactionRollupRulePreview` GraphQL query makes this possible, because it runs `query_sub_transactions`, the engine's real selection logic, with every filter of the rule applied on the server. Fetching this ground-truth count is Check 1 (exact impact), the core and always-run check of the tres-rollup-review skill in the TRES Finance plugin for Claude Code.